In a language-tutoring product, two calls keep coming back as failures. One asks the dictionary for an unknown word. The other requests a pronunciation clip, which the server returned without complaint.

The tutor is a Claude Managed Agents (beta) agent, and its self-hosted sandbox worker wraps the company's private MCP (Model Context Protocol) server as custom tools. The agent emits `agent.custom_tool_use`, the worker forwards the call, and the answer returns as a `user.custom_tool_result`.

Both outcomes are expected. When the MCP server reports a tool error, as with the unknown word, the worker posts an error tool result, which gives the model something to react to. The clip fails for another reason: MCP content that has no tool result equivalent surfaces as an error too. Audio blocks and resource links are examples. A tool meant for this agent should avoid returning those content types.